When someone is building an app that runs inside the Zoom Contact Center desktop client, the partner-built Zoom plugin wants Claude to remain on the Zoom Apps SDK path. Two skills are used together for that work: `zoom-apps-sdk` and the Contact Center reference skill. This instruction is written in the routing guardrail of that reference skill, `build-zoom-contact-center-app`, in the anthropics/knowledge-work-plugins repository.